The Auth0 plugin in the Claude marketplace walks developers through four parts of an authentication flow, according to its listing: login, logout, sessions, and protected routes. The listing adds that this guidance follows current patterns for the Auth0 SDK (software development kit), using the phrase "using current SDK patterns."